**Running long operations asynchronously in MCP**

Operations that take a long time can be executed asynchronously in the Model Context Protocol (MCP) through an official extension. That extension is called Tasks, and its identifier is `io.modelcontextprotocol/tasks`. Asynchronous task execution through it depends on both ends of the connection, because the client will not use Tasks unless client and server have each declared support in their capabilities' `extensions` field.